The `aia-generation` skill in Anthropic's claude-for-legal repository notes that a company's regulatory footprint, its saved list of applicable regimes, may have been set before a regime that now matters existed or took effect. When re-deriving the applicable regimes surfaces one that is missing from the footprint, the skill tells Claude to do three things: flag it in the recommendation section of the AI impact assessment, cite the authority, and recommend updating the footprint.